**Q: Our organization has HIPAA enabled and the browser inside Claude Desktop isn't working in Cowork. Can an admin turn it on?**

It depends on which of two situations applies. In a Team or Enterprise organization that has enabled HIPAA, the built-in browser for Claude Cowork stays off until an Owner turns it on in **Organization settings > Capabilities**, so an Owner can fix it there. The stricter case is when the HIPAA configuration is applied to Claude Code (local mode) and Cowork (local mode). Then the built-in browser isn't available at all, and no setting turns it on. Check whether that configuration is applied before asking an Owner to change the setting.